**Delete**, in a row's menu under **Storage destinations** on the Claude Console's Data retention page, starts deleting a storage destination for a customer-owned Amazon S3 bucket in Enterprise Frontier Safeguards (EFS, in beta) on Claude Platform. If the Console refuses, its message gives the reason. Select **Finish deleting** in the same menu if the row remains after a few minutes, and contact your Anthropic account team if it remains after an hour. In the Admin API, the delete for a draining bucket, one that workspaces have stopped using, takes more than one call.